Running for president of his housing cooperative, an electrician knows that certain questions will come up at the members' debate. When he improvises he rambles, and when he scripts his answers he sounds like he is reading.

Claude can help him make response cards, which are concise prepared answers to predictable questions. The aim is to identify the 5-10 topics or questions he is most likely to get. Claude predicts common challenges based on his position, then helps craft short responses he can practice until they feel natural. A prompt for this:

"Based on my position, what are the 5 questions I'm most likely to get asked? For each one, draft a 30-second response that directly answers the question, uses evidence, and doesn't sound rehearsed. I want to practice these until they feel conversational."